**What Claude for Financial Advisors is**

Claude for Financial Advisors is a plugin, which Anthropic describes as a bundle of skills. A user installs it from the plugin directory in Claude. It is not a new model, and it is not a separate app. The plugin is tuned for advisory practices and supplies three things: connections to the systems that advisors already use, ready-made workflows, and a guided setup.

The workflows cover recurring tasks in an advisory firm, such as client onboarding, meeting preparation and follow-up, portfolio reviews, proposals and compliance reviews. Review steps and audit trails are built into them.

Anthropic says the plugin is arranged around how Registered Investment Advisors (RIAs) run. By its account, Claude comes configured for an independent practice, and the connectors, workflows and approval steps that a firm needs are ready on day one, along with a guided path to help every advisor use it. Anthropic adds that workflow activity can be documented to support the firm's recordkeeping and oversight.

The division of labor between Claude and the advisor is stated plainly by Anthropic: "Claude does not give investment advice." Claude's part is to pull the information together and draft the analysis for the advisor to review. The advice and the decision stay with the advisor. In a portfolio review, for example, Claude gathers the material and produces a draft, while the advisor reviews it and decides what to recommend to the client.